The read-only list of a Claude Tag Bundle limits what that Bundle grants, and it does not cancel grants from other Bundles. In any Slack channel where a different Bundle gives write access to the same GitHub repository, Claude can still write to it. Keep this in mind when you set `read_only_repositories` through the Claude Tag API, which is in beta and available to Claude Enterprise organizations only.